**The `big_pages` option in desk_agent**

`big_pages` is an option in `desk_agent`, the auto-claims eval behind the Claude Cookbooks latency cookbook, that doubles the page sizes. Estimate lines go from 15 to 30, ledger rows from 10 to 20, and catalogue numbers from 20 to 40. It also changes three tool descriptions, so the same value must be passed to all three functions that accept it:

```python
tool_specs(*, big_pages=False)
first_turn(item, *, prefetch=False, big_pages=False)
call_tool(item, name, args, *, big_pages=False)
```